Going deep in a first founder conversation, instead of using it for introductions, was Jackie Vullinghs's clearest example of what returned time makes possible. The Partner's firm, Airtree, meets thousands of companies each year. By Vullinghs's account, the work itself is the same as before, and the change lies in what the team can do with the time it gets back. The depth in those first meetings comes from a company research Skill the firm uses in Claude Cowork.